After using Claude to summarize a month of vendor emails for her wedding, Elise likes to tidy up, and she wonders where the retrieved email data went and how to clear it. Data that Claude retrieves through the Google Workspace connectors (Gmail, Google Calendar, and Google Drive) is stored on Anthropic servers, protected by Anthropic's security infrastructure. It is retained with the chat in which it was retrieved. That link gives Elise a direct way to remove it: she deletes the chat, and the retrieved data is deleted with it. If she pulled emails, calendar events, or documents into several separate chats, each chat holds its own retrieved data, so she deletes each one she wants cleared.